**Removing a user profile with a gcloud access token**

A team on Google Cloud (Anthropic managed) removes a user profile by sending a DELETE request to `claude.googleapis.com`. In curl, the output of `gcloud auth application-default print-access-token` fills the bearer token, and the project comes from `$ANTHROPIC_GOOGLE_CLOUD_PROJECT`:

```bash
curl https://claude.googleapis.com/v1/projects/$ANTHROPIC_GOOGLE_CLOUD_PROJECT/locations/global/claudeOrganization/invoke/v1/user_profiles/$USER_PROFILE_ID \
    -X DELETE \
    -H 'anthropic-version: 2026-10-21' \
    -H "Authorization: Bearer $(gcloud auth application-default print-access-token)"
```

The application should have quit sending the `uprof_...` ID before running it. This request is the Google Cloud version of Delete User Profile, which the Claude API reference documents as beta.